**Worked example: a non-lawyer screens a caching invention**

Suppose a user whose role is non-lawyer runs the invention screening skill from the ip-legal plugin, part of Anthropic's claude-for-legal repository on GitHub:

```
/ip-legal:invention-intake "a new cache-eviction algorithm that uses a learned model rather than LRU; conceived Q1 this year, not yet disclosed, engineering prototype in internal staging"
```

The `/invention-intake` skill is a first-pass screen of an invention disclosure, and its output is a memo with a bottom line of PURSUE, INVESTIGATE or DECLINE. Assume this memo comes back INVESTIGATE, the verdict for a disclosure that needs more information on a specific open item.

**How the memo ends.** Because of the user's role, the skill's non-lawyer gate applies, and its instructions have Claude close the memo with a set notice. That would hold whether or not this user had access to an attorney.

**What the user is told to do.** The notice treats INVESTIGATE and PURSUE alike. Under either verdict the user should not file and should not draft claims. Two documents go to patent counsel: the memo and the disclosure it was based on.

**If no counsel is engaged yet.** The notice names a starting point. One option is the contact recorded in the practice profile, the configuration written by the plugin's cold-start interview. The other is the IP referral service of the user's professional regulator. For a user in the US, that means the state bar. In England & Wales it is the SRA/Bar Standards Board, and in Scotland, Northern Ireland, Ireland, Canada or Australia it is the Law Society. A user elsewhere is pointed to the equivalent in their own jurisdiction.